**I wrote hooks on the Enterprise Admin Console's Claude Code page for terminal users. Claude Desktop users who never sign in from Claude Code are unaffected, correct?**

Not in Claude Desktop 19.56994.0 or later. From that version, the hooks and restrictions in the JSON on the **Claude Code** page also apply in Code sessions in Claude Desktop, whether or not developers sign in from Claude Code. Hooks that you already saved start to run in those sessions. Check `onFailure` on each hook before developers update. If it is `block`, install the hook's program on every computer that runs Claude Desktop. On a computer without the program, Claude Code blocks each tool call that the hook matches.